A fact-checker going through a stock report has two recurring irritations: web addresses that he must copy and paste by hand, and revenue figures that differ from the spreadsheet behind them.

Both are covered by Task 5 (Report Assembly) of the initiating-coverage skill, which ships in the equity-research plugin of Anthropic's anthropics/financial-services repository. For citations, the Task 5 reference tells Claude to make all of them clickable hyperlinks, not plain-text URLs, and to test multiple links to verify that they work. For numbers, it tells Claude to verify all figures against the Excel financial model, which they must match exactly.

Claude may not drop these checks at the end of a long job. The reference lists skipping verification as a pitfall and states, "Quality check is NOT optional".